**Two places to audit for index-based parsing**

Before routing traffic to Claude Opus 5.6, look at both response paths in a Messages API client. In the non-streaming path, search for expressions like `content[0].text`. In the streaming path, look for a handler that takes whatever block arrives first as the text. Each relies on position, and each breaks because Claude Opus 5.6 can place `thinking` blocks at the front. Replace the position logic with a test of every block's `type`, such as `block.type == "text"` in Python.